**Where the test records come from**

Tens, hundreds or even thousands of different sample inputs might go into a real-world test of a prompt. A developer does not have to write all of them personally, because Claude can be used to generate the records; putting them together by hand is the other option. However they are produced, these records form the evaluation dataset, which is created in step 2 of a typical prompt evaluation workflow and merged with the prompt being measured.